A desktop administrator named Rafael told Claude Desktop on 3P to refuse SSH sessions that would run without the sandbox. On servers run by another team, which have their own launcher and their own Claude Code managed settings, unsandboxed sessions still start.

The key he set, `sshHostSandboxUnavailable`, has two host-side limits. It has no effect where an SSH host's launcher locates Claude Code. And where a host's managed settings replace the administrator's, it applies only if the settings on that host turn a sandbox on. A host's own Claude Code managed settings replace the app's rules unless they set `parentSettingsBehavior` to `"merge"`.

For both cases, the host's settings can require a sandbox. Rafael raises this with the server team and points out the side effect: host settings also apply outside SSH sessions.